A tiling-quote app written in C# should let Claude hand off arithmetic, such as adding the floor areas of two rooms. The developer has already declared two numeric arguments, `a` and `b`, but is unsure where the values show up and how to send the total back.

In the Claude C# SDK's tool runner (beta), which executes tools on Claude's behalf, that logic lives in the `Run` delegate of a `BetaRunnableTool`. The delegate is written as `(toolUse, _) => ...`, and the arguments Claude chose are in `toolUse.Input`, indexed by name. Numbers come out with `GetDouble()`; a text argument would use something like `toolUse.Input["location"].GetString()`.

```csharp
Run = (toolUse, _) =>
{
    var a = toolUse.Input["a"].GetDouble();
    var b = toolUse.Input["b"].GetDouble();
    return Task.FromResult<BetaToolResultBlockParamContent>($"{a + b}");
},
```

The sum is interpolated into a string, which becomes a single text content block in the tool result.